A project manager asks Claude to review his status reports and gets back long paragraphs of feedback. He wants to see at a glance what failed and what to fix first.

Anthropic's Education Report "How people check Claude's work" includes a sample prompt for a reusable QA-check skill whose output is a visual scorecard published as an artifact, not a text report. A verdict at the top names the single most important fix. A one-row strip shows every question's status: pass, fail, or flagged. Below it, each question gets a row with the status, the quoted line from the draft, and one concrete fix. The prompt closes with these instructions:

```
The chat reply after a run should be two lines, the verdict and the counts. Show me the skill for review, then run it once on my example so I can see the scorecard.
```

He therefore reviews the skill first, then sees it run once on his example report.